`default_inference_geo` and the per-agent `inference_geo` pin divide the work across a fleet of Claude Managed Agents (beta). Set the workspace's `default_inference_geo` so that unpinned agents inherit the right geography. Reserve the pin for agents whose residency must never depend on that default. Since a pin is enforced on every turn and not just at creation, it suits cases where the guarantee has to survive changes made after the agent ships.